A managing partner considering an AI assistant for his firm wants to hear from practicing lawyers rather than from vendors' executives. Anthropic's case study on Thomson Reuters quotes customers of CoCounsel, the Thomson Reuters AI platform that Claude in Amazon Bedrock helps to power.

Greg Siskind, Founder of Siskind Susser PC, described CoCounsel as "Outstanding... It's like having an associate lawyer ready to take on an endless number of delegated tasks and deliver it all in minutes." Colin Calvert, Partner at Fisher Phillips, spoke about where it is headed at his firm: "CoCounsel will become a foundational tool for our firm. Its efficiency is staggering and frees up more of my time to focus on higher-level, more strategic work." Both are personal assessments, and Calvert's first sentence is a prediction.